**Q: `IndexedDB`, `Local Storage`, `Session Storage` in the Claude-3p folder: just window positions and such?**

That is part of it, but they hold more. In Claude Desktop on third-party (3P), `IndexedDB/`, `Local Storage/`, and `Session Storage/` store renderer-side UI state, meaning state of the app's interface such as window layout, recent folders, and preferences. They also store messages that the user typed and didn't send, and those drafts can include the files attached to them.

For example, if you write half a message, attach a document, and never send it, both the text and the document can be in these folders. All three are in the application-data directory, which is `~/Library/Application Support/Claude-3p/` on macOS.